A corporate trainer splits her workshop into small groups, each with its own worksheet in an app running inside Zoom. When she moves an attendee from one group to another, the attendee's screen still shows the previous group's worksheet.

The Zoom Apps SDK provides `onBreakoutRoomChange` for this case. It fires when the user moves between breakout rooms. The events reference in the zoom-apps-sdk skill of the partner-built Zoom plugin says what the handler should do: re-fetch the meeting UUID (the meeting's identifier) and the state for the new room. Doing so replaces the data that the app loaded for the old room.

```javascript
zoomSdk.addEventListener('onBreakoutRoomChange', (event) => {
  // Re-fetch meeting UUID and state for new room
});
```

Her developer also has to include `'onBreakoutRoomChange'` in the `capabilities` array and register the listener after `zoomSdk.config()` succeeds.